Lena works in partnerships and met someone new on a call this afternoon. Normally she would open a blank contact form in Salesforce, copy his details from the calendar invite field by field, save, and only then record the call against him.

Claude in Chrome, available to all paid plan users, can create the missing Salesforce contact and link the call activity to it in one step. With Google Calendar and Salesforce logged in, she supplies what she knows and points Claude to the invite for the remainder. A prompt of this kind reads:

```
Go ahead and create a contact for Alex at NewCo. His title is Director of Partnerships—you can pull the rest from his email signature in the calendar invite. Then log the activity against that new record.
```

Claude asks for her approval before clicking "submit" or a similar action button.